**Q: Which endpoint gives me the RBAC groups in our Claude Enterprise tenant? And can I fetch just one?**

Both operations are among the Claude API's beta organization endpoints, under `/v1/organizations/rbac_groups`. RBAC stands for role-based access control. To see the RBAC Groups in the Claude Enterprise tenant, call List RBAC Groups. When you already have a group's ID and want only that group, call Get RBAC Group and put the ID in the path in place of `{rbac_group_id}`.

```
GET /v1/organizations/rbac_groups
GET /v1/organizations/rbac_groups/{rbac_group_id}
```

The first request returns the list of groups, and the second retrieves a single RBAC Group by ID.